A travel-booking startup replaced the access token that its itinerary agent uses for an outside service. The developer fed the new token to Terraform and ran a plan, which reported nothing to change.

The token is supplied through `token_wo`, a write-only argument of `anthropic_beta_vault_credential` in the Anthropic Terraform provider (beta). Write-only values are sent to the API and kept out of state and plans. Terraform cannot tell when such a value changes, and the API never hands secrets back.

For this reason every write-only argument comes with a companion `_wo_version` argument. For `token_wo`, the companion is `token_wo_version`. Changing the companion's value is what makes Terraform send the new secret.

The fix is to provide the rotated token, change `token_wo_version` in the credential resource, and apply. Every later rotation needs the same step, and so does any other write-only argument, each through its own `_wo_version`.